When a person and an AI have a vocabulary in common, settled patterns for how they interact, and ways to build on what was exchanged earlier, their collaboration has three features that Claude Academy's Teaching AI Fluency course singles out. The course lists shared vocabulary, established interaction patterns, and mechanisms for building on previous exchanges as elements included in a successful cognitive environment.